Step 6 of the dsar-response skill in Anthropic's claude-for-legal privacy-legal plugin is "Log it," because Data Subject Access Requests (DSARs) get audited. The record covers the date received, the date identity was verified, the date responded, what was produced or deleted, the exemptions claimed and their basis, and who handled the request. A team that uses a DSAR tracking tool creates the record there; otherwise a log file works.